A full record of one run of Anthropic's computer use demo consists of the chat transcript and each HTTP exchange, with request headers, request JSON and response JSON. Auth headers do not survive into the saved files: anything after `authorization:` or `x-api-key:` on a header line becomes `[REDACTED]`. Producing the record involves choosing a model and tool version, setting the thinking mode if requested, submitting a prompt and waiting until the loop is idle. The Playwright script that automates all of it is `drive.py`, part of the `verify` skill in the claude-quickstarts repository.